Luis maintains an open-source library and lets Claude Code run shell commands in his repository. He would like a force push or an `rm -rf` stopped before it happens, and he is also tired of confirming harmless operations.

Both goals belong to the PreToolUse hook, a script that Claude Code runs after Claude picks a tool and before that tool executes. Anthropic's December 11, 2025 hooks article suggests four uses for it. It can block dangerous Bash commands like rm -rf or force pushes. It can auto-approve safe, repetitive operations to reduce prompt fatigue. It can validate file paths before writes to prevent accidental overwrites. It can also modify tool inputs to inject project-specific defaults. Because the hook runs before execution, Luis's script gets the chance to stop a destructive command while it is still only planned.